**I heard the GoodMem plugin only has a few tools for saving and searching memories. Is that right?**

No, the toolset is much larger than that. The GoodMem plugin in the Claude plugin marketplace exposes 41 MCP tools, organized into 10 functional namespaces. Semantic retrieval and memory spaces are among the areas they cover, and so are embedder management, the registration of LLMs and rerankers, OCR, and administration. Claude calls these tools when a user asks for a GoodMem operation in natural language. For the complete reference to all of them, the plugin provides the slash command `/goodmem:mcp`.